The Invoices section of a Claude Team plan organization's account lets an organization owner open and download any invoice. After finding that section, the owner clicks "View" next to the invoice they want, which opens a new Stripe tab. Clicking "Download invoice" there completes the task. These steps apply to Team plans purchased directly on the web.